After her company launched a rewritten phone app, a QA engineer found her days filled with small bugs, each needing someone to pick it up and patch it. She asks whether any team lets software resolve these without a person sitting over each one.

At etoro, that role belongs to AutoFix. According to Anthropic's customer case study, AutoFix is an etoro AI system that picks up bugs in etoro's new mobile app and resolves them unattended. That app is the one etoro rebuilt on a modern React Native stack in 2026, with most of the new code written with Claude Opus 4.8. AutoFix works on bugs, while a companion system called AutoBuilder takes a Jira ticket through to a shipped feature. etoro reports that its bug fixing is now 19 times faster.